The save was refused. A developer of a garden-center plant advisor had picked his bucket and clicked through the workspace settings, then learned that a toggle on another page was off and that his hand-written AWS policy didn't cover it.

He is turning on Enterprise Frontier Safeguards (EFS), which is in beta, on Claude Platform on AWS. EFS turns on Access Transparency, which can't turn on while the Compliance API is off, so Anthropic refuses the save. The **Compliance API** toggle is on the Compliance page of the Claude Console, and changing that setting takes the `aws-external-anthropic` IAM action `UpdateComplianceSettings`.

His policy should also include `GetAccountPrograms`, the action for seeing what Anthropic has approved for the organization. A custom policy for EFS setup allows both actions on `Resource: "*"`.